**Am I free to call the gateway key whatever I want in the Kubernetes Secret, say `gateway-key`?**

That name won't work. In self-hosted Claude Managed Agents on Kubernetes, you store the key in the `cma-server-upstream` Secret (named differently under `earlierNames: true`), using the name that `env` gives in `inference.credentials`. The server chart then passes that variable to the servers.

```yaml
inference:
  credentials:
    supplier: env
    env: { var: LLM_GATEWAY_KEY }
```

With these settings, the Secret's entry is `LLM_GATEWAY_KEY`. The name takes capital letters, digits, and underscores, so the lowercase letters and hyphen in `gateway-key` rule it out. The chart also refuses a name that it or the server already uses for something else, and `HTTPS_PROXY` is one such name.